# Decision guide: do dynamic workflows fit your platform and data terms?

Dynamic workflows is a beta feature of Claude Managed Agents in which an agent writes a program, called a workflow, that runs many agents and merges what they return. Three questions help settle whether a project can adopt it.

**Which platform does the project use?** The Managed Agents API offers dynamic workflows on the Claude API, on Claude Platform on AWS, and on Claude Models on Google Cloud (Anthropic managed). On any of these the answer is yes, with the understanding that the feature is in beta on all three.

**Must the workload run under zero data retention (ZDR)?** If so, Managed Agents is generally not a match, because it is not eligible for ZDR, and dynamic workflows share that status. A single exception exists: self-hosted Managed Agents under Legacy ZDR. Both parts of that condition matter, the self-hosting and the Legacy ZDR arrangement. Keep in mind how the product stores work. A session is a stateful resource, and its transcript stays in place until you delete it.

**Must the workload be HIPAA eligible?** If so, dynamic workflows are ruled out. Managed Agents is not eligible for HIPAA, and that status extends to every one of its sub-features. The Legacy ZDR exception concerns ZDR only, and no matching exception is given for HIPAA.

A project that runs on one of the three platforms and has neither requirement passes all three checks. Its team should still decide when session transcripts get deleted, since they persist until someone does so.